**Big machine, big fan-out. How do I get a Claude Code workflow to run more agents in parallel, and what does it cost me?**

Set `CLAUDE_CODE_WORKFLOW_MAX_CONCURRENT_AGENTS`, available in Claude Code v2.1.269 or later. It controls how many agents a single workflow run executes at once and accepts `1` to `256`.

```bash
export CLAUDE_CODE_WORKFLOW_MAX_CONCURRENT_AGENTS=48
claude
```

The cost is memory. Each running agent's transcript stays in Claude Code's memory, so higher values raise memory use. Also note that an out-of-range number such as `500` isn't reduced to the maximum. It keeps the default of up to 16 agents, as does any spelling other than plain digits.